# Glossary: five terms on a Claude agent's token bill

**Minimum cacheable prompt length.** Prompt caching stores a repeated prompt prefix for reuse, but only when the prompt reaches a model-specific floor: 4,096 tokens on Claude Haiku 4.5 and 512 on Claude Haiku 5.5. When Anthropic ran 79 scripted tasks as Claude Managed Agents sessions on October 7, 2026, Claude Haiku 4.5 left 80% of its requests uncached, each with a prompt of about 4,100 tokens or fewer.

**Long context pricing.** Claude Haiku 5.5 prompts over 100,000 tokens pay higher prices. Roughly 5% of its requests in that run were so long, yet they produced 73% of its cost. Token prices were up to 90% below Claude Haiku 4.5's, while the token cost of the tasks fell about 75%.

**Caching factor.** This is a run's cost with all input at the input price and output unchanged, divided by its cost with caching. Managed Agents applies caching itself, so Anthropic computed the factor from recorded token counts. Claude Haiku 5.5's October 7 run gave 1.7 with each session priced by itself. Its 87 requests over 100,000 tokens paid long context prices in both totals.

**Output tokens.** The count includes thinking tokens as well as the visible answer. In an August 2026 answer-format test, Claude Sonnet 5 received no thinking setting, ran at its default, and included thinking in about half of its responses.

**`defer_loading`.** This marks a tool definition to sit behind tool search instead of being loaded. In a 20-issue triage job on Claude Sonnet 5 (August 19, 2026, caching on), loading every definition raised cost per run from $0.55 at 7 tools to $1.02 at 502, though no added tool was called. Deferring the added definitions kept it at $0.55 to $0.56, 45% less at 502 tools.